**Midway through, the agent needs the backend repository too**

Picture an agent in Claude Managed Agents (beta) working on `https://github.com/org/frontend` when the task turns out to involve `https://github.com/org/backend`. The existing session keeps its original repositories for as long as it lives. The way forward is a new session whose `resources` array lists both. GitHub repositories are cached, so a later session that reuses the frontend repository starts faster.